The on-call engineer for an aquarium's water-quality dashboard gets paged whenever Claude's analysis fails, even when the cause is a typo in a script. She wants to separate tool trouble from ordinary script bugs.

The code execution tool reports the two differently inside the tool result block. If the tool itself hits an error, `content` has an error type and an `error_code`:

```json
{
  "type": "bash_code_execution_tool_result_error",
  "error_code": "unavailable"
}
```

A Bash command that ran and then failed produces the normal result type, with a non-zero `return_code` and error messages in `stderr`:

```json
{
  "type": "bash_code_execution_result",
  "stdout": "",
  "stderr": "NameError: name 'ph_level' is not defined",
  "return_code": 1,
  "content": []
}
```

Her alerting should branch on the `type` of `content` first. For `bash_code_execution_result`, it then checks `return_code`, where 0 means success.